# Runbook: offboarding a developer from the Claude apps gateway

When a developer leaves, one piece of spend-limit data calls for a manual step, and the rest expires without intervention.

## Delete the per-user cap

A per-user cap is a spend limit with scope type `user`, aimed at one developer by their OpenID Connect (OIDC) `sub`. Caps are stored in the gateway's `spend_limits` table along with pooled budgets, and that table keeps its rows until they're deleted via the API. Remove any cap that the developer had with `DELETE /v1/organizations/spend_limits/{id}`:

```bash
curl -sS -X DELETE \
  "https://claude-gateway.internal.example.com/v1/organizations/spend_limits/$LIMIT_ID" \
  -H "x-api-key: $GATEWAY_ADMIN_WRITE_KEY"
```

Set `LIMIT_ID` to the ID of the cap. A scope can hold one cap per period (`daily`, `weekly`, `monthly`), so one person may have more than one to delete.

## Let the spend and identity rows age out

The developer's remaining rows disappear on the gateway's retention windows:

- **`spend`** has their period-to-date counters in cents. The window is `admin.spend_retention_months`, 13 by default.
- **`principal_emails`** has their last-seen email, display name and identity provider (IdP) groups, and it contains PII. The window is `admin.identity_retention_days`, 90 by default, and the clock starts at their last activity.
- **`principal_groups`**, kept from gateway v2.1.317, has the IdP groups found in their tokens, organized by UTC day. It also contains PII. The same `admin.identity_retention_days` setting applies, but the 90-day default counts from each row's own day.

Because of that difference, a developer's older `principal_groups` rows can expire while the person is still active, whereas the `principal_emails` window keeps restarting with activity.